**What kind of organisation is the Garvan Institute? I keep seeing it mentioned alongside Claude.**

The Garvan Institute of Medical Research is an Australian biomedical research institute. Anthropic's customer Q&A, titled "How the Garvan Institute is changing the way it does science with Claude," describes it as one of Australia's leading institutes of that kind, with deep expertise in three fields: genomics, immunology and cancer. Its name comes up with Claude because Garvan has adopted Claude across its research and operations, and Anthropic interviewed three of its senior people about that work: Chief Scientific Officer Professor Sarah Kummerfeld, Professor Joseph Powell and Professor Daniel MacArthur.